**Q: We'd like to pick the PIN ourselves for Zoom cobrowse sessions. Which settings handle that?**

Two config options prefixed with `byop` cover custom PINs in the Zoom Cobrowse SDK. `byop.enabled` is a boolean described as "Use custom PINs", so it is the switch that turns them on. `byop.pin` holds the custom PIN value itself, and its type is string, not number.

That description comes from the Cobrowse SDK API reference in the partner-built Zoom plugin, found in Anthropic's knowledge-work-plugins repository on GitHub. Like the other options listed there, both are set in the config object given to the constructor:

```javascript
const cobrowse = new ZoomCobrowse(config);
```